Will turning off streaming for a single request break a Claude prompt cache match? No. The cached prefix does not include how the response is delivered, so a non-streaming request still reads the same entry. That lets a chat app on Claude Fable 5.2 or 5.1, or Claude Mythos 5.2 or 5.1, refresh an idle entry at no penalty. Its `max_tokens: 0` keep-alive would be rejected with `stream: true`, so the keep-alive goes out with `stream` off.